**How client-side tools give a Claude support chatbot dynamic abilities**

A support chatbot built only from a prompt can repeat the static content it was given. Client-side tool use on the Claude API extends it so that it can take actions and fetch information during the conversation, for example producing a car insurance quote for one particular driver. Design begins with an inventory: write down each external tool or API that the prompt should use. Anthropic's customer support guide keeps that list to a single entry, a tool that calculates a quote.

Each tool is described to Claude as an object with three keys. `name` identifies the tool, `description` says what it does, and `input_schema` spells out the arguments. The schema has `"type": "object"`, a `properties` map in which every parameter gets a `type` and a `description`, and a `required` array of parameter names. This shortened Python illustration has only two parameters:

```python
tool = {
    "name": "get_quote",
    "description": "Calculate the insurance quote based on user input. Returned value is per month premium.",
    "input_schema": {
        "type": "object",
        "properties": {
            "make": {"type": "string", "description": "The make of the vehicle."},
            "year": {
                "type": "integer",
                "description": "The year the vehicle was manufactured.",
            },
        },
        "required": ["make", "year"],
    },
}
```

The guide's full `get_quote` tool uses that same description and requires five inputs: the strings `make` and `model`, and the integers `year`, `mileage` and `driver_age`.

Nothing in this object computes a premium. The definition gives Claude a way to signal that the application should use a tool, along with the argument values that Claude has chosen. The arithmetic, or the lookup, happens in code that the developer writes, such as a Python function also named `get_quote`.